**Q: So if I merge a change to one package in anthropic-sdk-typescript with the `skip-changelog` label, it might not be in the next release at all? Did I understand that properly?**

You did, for the setup where PRs add changelog entries and `.version-manifest.json` lists several packages. The repository's `CLAUDE.md` contributor guide says each package then has its own `CHANGELOG.md` and its own `.changelog/` directory, and a PR adds an entry to every package it changes.

A release leaves out any package whose `.changelog/` holds no file. Your change, merged with `skip-changelog` and therefore without an entry, ships only once another change has added an entry for that same package.